Updating an agent in Claude Managed Agents with a real change produces a new version, which is more than a quick experiment needs. To see how one session behaves on another model, or with one more tool, a developer can leave the agent untouched and alter only that session. The mechanism is an `agent_with_overrides` object passed as `agent` at session creation. It identifies the agent by `id`, optionally selects a `version` (latest if left out), and may replace `model`, `system`, `tools`, `mcp_servers` or `skills`.